Finding where a Claude-powered app has room to improve is the job of the first few rounds in a sample eval hill-climbing approach, which repeatedly edits the app and rescores it on a fixed eval. Those rounds try different levers, namely the system prompt, tool descriptions and `effort`. Throughout, a tweak as small as rewording one line is passed over in favor of a new rule or a rewritten section, because a round is worth spending only on a change that can clear the eval's noise floor.